Raj, a junior developer at an online plant nursery, has set up his assistant, attached the orders file and created the job. He has not yet found where to say what he actually wants analyzed.

In Claude Managed Agents, a session (a running agent instance inside an environment) receives its task as an event, which is a message between the application and the agent. After creating the session, Raj sends a `user.message` event whose `content` holds a text block. In Python:

```python
prompt = "Analyze the orders in /mnt/session/uploads/orders.csv by region."

client.beta.sessions.events.send(
    session.id,
    events=[
        {"type": "user.message", "content": [{"type": "text", "text": prompt}]},
    ],
)
```

The session ID is the first argument, and `events` is a list. The agent starts working immediately once the event is sent. Raj can follow its progress by iterating over `client.beta.sessions.events.stream(session.id)`.